**Q: Experienced with text calls to the Claude API, never sent a picture. What does the message content look like?**

You pass a list of content blocks in the user message, with an image block sitting alongside your text blocks. Here is the content in Python for a base64 PNG followed by a question:

```python
[
    {
        "type": "image",
        "source": {
            "type": "base64",
            "media_type": "image/png",
            "data": image_bytes,
        }
    },
    {
        "type": "text",
        "text": "What do you see in this image?"
    }
]
```

The outer `type` marks the block as an image. Inside `source`, `type` says the data is base64, `media_type` names the format, and `data` holds the encoded image, here a string variable called `image_bytes`. The text block carries your question about the image.